# Reference table: settings to inspect before an older release starts

This table applies to self-hosted Claude Managed Agents deployments that use workload authorization grants (WAG, in beta). With grants, the server signs a short-lived token for an agent and exchanges it at an authorization server for access to an MCP server. A vault's `wag` credential names that MCP server. Check each row against the release that you're rolling back to.

| Item | Applies to | Required state | Reason or note |
|---|---|---|---|
| `agent_identity.wag` | Release 0.17 or earlier | Not set | The release has no grants and can't start with the setting present |
| `client_id` under `agent_identity.wag` | Any release that lacks `client_id` there | Not set | The release can't start if it's set |
| `agent_identity.direct.audiences` | Every rollback | No authorization server's issuer URL or token endpoint | An MCP server could otherwise offer an agent token there as a grant |
| `mcp` lists | Every rollback | No host of a `wag` credential or an authorization server | On a release with grants, these hosts go back in last |
| `CMA_MCP__ALLOWED_HOSTNAMES` | Every rollback | The same two kinds of host left out | Same timing as the `mcp` lists |
| Signing key and removed access | Every rollback | Your later changes repeated in the old files | Those files can bring back an earlier key and access that you removed |

The edits in the last row must be finished before the old release starts.

One item sits on the client side. Release 0.17 and earlier refuse the `self-hosted-2026-12-01` beta on environment and skill requests, so clients must stop sending that beta when you return to one of those releases.